**Need an enum for web fetch `error_code` values. How many, and what are they?**

The Claude API's web fetch tool has ten. They appear in the `error_code` field of a `web_fetch_tool_result_error`, inside a 200 response:

1. `invalid_tool_input`: malformed URL or non-HTTP(S) scheme, for example
2. `url_too_long`: over 250 characters
3. `url_not_allowed`: blocked by domain filtering or Anthropic-side restrictions
4. `url_not_in_prior_context`: not seen earlier in an allowed source
5. `url_not_accessible`: HTTP error while fetching
6. `too_many_requests`: rate limit exceeded
7. `unsupported_content_type`: content type not supported
8. `content_too_large`: PDF limits exceeded, or content other than text, HTML, or PDF doesn't fit the context window
9. `max_uses_exceeded`: maximum tool uses exceeded
10. `unavailable`: internal error